PDF Tools, a PDF plugin in the Claude marketplace, is a package aimed at local use. Its listing says that it targets Claude Desktop and other local MCP hosts today, an MCP host being the application to which the plugin returns document content for analysis. The listing also states a limit: the package does not yet include a remote Claude/Cowork connector.